`ga4-landing-view-grain` is a skill in GA4 Skills by Automations.app, a Claude marketplace plugin for Google Analytics 4 (GA4). It audits GA4 landing pages and page-path/content reports, checking for mismatched scope, repeated views, mixed hosts and web/app stream scope. The skill also builds actionable content comparisons.